**`/clear`, `/resume`, and `/branch` reset `$.state`**

The Claude Code commands `/clear`, `/resume`, and `/branch` return a mod's `$.state` values (its reactive session storage) to their defaults and fire the `classic.SessionStart` event. A mod that copies a value from its persistent `$.store` into `$.state` at `session.start` therefore has to repeat the copy in a `classic.SessionStart` hook. Skipping that hook has two effects: the drawing shows the default, and a callback that saves the `$.state` value overwrites what the mod had stored.